An operations lead at a wealth firm manages work that runs through several stages, draws on a lot of specialist knowledge, and has to come out the same way each time with someone checking it. She wonders whether any investment firm has put AI on that kind of job.

T. Rowe Price has. In the September 10, 2026 announcement with Anthropic, the global investment management firm listed multi-step processes as one of three areas of its investment process where it uses Claude. For these, T. Rowe Price teams work with Claude Cowork on knowledge-intensive tasks where consistency and oversight matter. The other two areas are research, also done with Claude Cowork, and tool building with Claude Code. Each application at the firm is owned by the business and governed by T. Rowe Price's standards for responsible use.